A paralegal complains that a colleague's contract-summary add-on will not open for him, yet the law firm's support tool shows his name among its recipients.

The tool reads shares, the Plugins API's record of who the owner of a member-owned plugin has shared it with, from `GET /v1/organizations/plugins/{plugin_id}/shares` (Claude Enterprise organizations, scope `read:plugins`). Being listed does not settle access. A share takes effect only while that kind of sharing is turned on for the organization in claude.ai, so support should check that setting next.

Shares come in three kinds: `organization` covers every member, `rbac_group` covers a group, and `organization_member` covers one named person. The paralegal's share is the third kind, identified by `user_id`:

```json
{ "type": "organization_member", "user_id": "user_01WCz9BvGLdMYRUMmcAxMWvW" }
```

Filtering the list by `target_type` narrows it to a single kind.